**Q: My skill explains a long-settled doctrine but also bundles specific forms and filing deadlines. I'm guessing that rules out marking it stable in legal-builder-hub?**

Your guess is right. The freshness guide for legal-builder-hub, in Anthropic's claude-for-legal repository, says that `freshness_category: stable` should be used rarely. It fits skills that bundle the text of a doctrine, such as the elements of promissory estoppel, or the structure of a framework, such as the shape of the FRCP discovery timeline.

A skill that bundles specific rule text, specific thresholds, specific forms or specific procedural deadlines is not stable, even if the underlying doctrine is. The bundled artifact is the thing that goes stale. For doubtful cases, the guide's instruction is "If in doubt: not stable."